**Q: I kicked off a Claude Code session on claude.ai this morning. Can I pick it up in VS Code on my laptop, and will both stay in step?**

You can continue it locally, but the two won't stay in step. If you signed in to the Claude Code VS Code extension with a claude.ai subscription, open Session history or the sessions list, click the **Cloud** tab, and select the cloud session you want. On versions before v2.1.333, that tab is labeled **Web**.

Resuming makes the extension download a copy of the conversation history to your computer. Anything you do from that point stays local, because changes don't sync back to claude.ai.